**Q: When an LLM classifies a support ticket for routing, how can I see why it chose a team and still parse the answer easily?**

The `route` function in Anthropic's December 2024 Claude Cookbook notebook "Basic workflows" handles this with chain-of-thought, meaning the model explains itself before committing to a choice. Its selector prompt lists the available teams and requests this XML layout:

```
<reasoning>
Brief explanation of why this ticket should be routed to a specific team.
Consider key terms, user intent, and urgency level.
</reasoning>

<selection>
The chosen team name
</selection>
```

Reasoning comes first and the team name second. The Python code then pulls each part out separately with the notebook's `extract_xml` helper, printing the reasoning and using the selection to choose the specialized prompt. This is demonstration code rather than production code.